Blanking out a credential in a startup script, for example with `export ANTHROPIC_AUTH_TOKEN=""`, looks like a way to let Workload Identity Federation handle authentication. The Anthropic SDK can still give that empty string its place in the precedence order, and the result is an authentication failure with an empty credential. The variable has to be gone from the environment entirely, which is the job of `unset VAR`.